`anthropic.BetaManagedAgentsMCPOAuthRefreshParams` is the type of the `Refresh` field on a new MCP OAuth credential in a Claude Managed Agents vault, as defined by the Go SDK. `TokenEndpoint`, `ClientID` and `RefreshToken` are plain strings. `Scope` is wrapped in `anthropic.String(...)`. `TokenEndpointAuth` is a union that says how the client authenticates to the token endpoint.

```go
refresh := anthropic.BetaManagedAgentsMCPOAuthRefreshParams{
    TokenEndpoint: "https://slack.com/api/oauth.v2.access",
    ClientID:      "1234567890.0987654321",
    Scope:         anthropic.String("channels:read chat:write"),
    RefreshToken:  "xoxe-1-...",
    TokenEndpointAuth: anthropic.BetaManagedAgentsMCPOAuthRefreshParamsTokenEndpointAuthUnion{
        OfClientSecretPost: &anthropic.BetaManagedAgentsTokenEndpointAuthPostParam{
            ClientSecret: "abc123...",
        },
    },
}
```